After an afternoon of edits that exist only on his own computer, a mobile developer named Tomás asks Claude in Slack to review the changes. Claude's review doesn't reflect any of them, although it follows the team's written conventions.

Both results come from how Claude Tag, Anthropic's Slack app, starts its work. A Claude Tag session behaves like a session of Claude Code on the web: it works from a fresh clone of the repository, not from files on the user's machine. Edits that live only on Tomás's computer aren't in that clone. The `CLAUDE.md` files and skills checked into the repository do apply, just as they do in a web session, which explains why the conventions were followed. For Claude to see his changes, Tomás needs them in the repository that the session clones.